**ngrok as a Claude plugin**

Among the plugins in the Claude marketplace on claude.com is one for ngrok, which a user can add to Claude from its listing page. The listing sums up the purpose in one line: "Put your apps, APIs, agents and devices online securely: add login, block bad traffic, debug every request."

ngrok is described there as developer infrastructure that routes and secures traffic to apps, APIs and AI models. Its job, in the listing's account, is to manage connectivity between all of the tools and platforms that a developer uses to put services online. Two things are said not to matter: where those services are deployed, and what network they are on.

The places where the plugin operates match that description. It works with endpoints in four settings: a laptop, servers, Kubernetes and device fleets. One further ability is tied to a particular product. When the plugin is used in Claude Code, it can also start tunnels from the user's own machine.

AI models count among the destinations for traffic, and the listing gives two example requests that concern them. In the first, the user asks Claude to route AI prompts between local LLMs (large language models) and frontier models. In the second, the user asks Claude to fail over prompts between frontier and open weight models. The pairings differ: routing is offered for local and frontier models, while failover is offered for frontier and open weight models.